The Candid connector, which brings Candid's data on nonprofits and foundations into Claude, is available to all paid Claude plan users. Basic search costs nothing extra on any paid plan, and it works without a separate Candid account. Some advanced features are an exception, because they may require additional authentication. The connector is currently in beta, with core functionality available.